# Troubleshooting: I reduced Claude API input and latency did not improve

**The full task takes as long as before.** Check which wait you are timing. Cutting input helps time to first token (TTFT), the delay before the response starts. When the measure is the whole task, writing output usually takes most of the time, and the smaller prompt mostly shows up as a cost saving.

**The agent now makes more calls.** Tool search keeps deferred tool definitions out of context until the model loads them, and skills defer instructions the same way. Deferral, trimming and narrow-access tools can each add a call or shift tokens elsewhere, and the model may use turns retrieving what used to be inline. Compare with and without the change on your eval (your test tasks) and keep the version it supports.

**TTFT jumps after older content is cleared.** Context editing removes older content from a long conversation on the server, and the prompt cache restarts at that point on every clear. Many small clears mean many restarts. Clear a larger amount at a time so that each restart pays off, and confirm on the eval that recall holds up.

**The prompt audit made things longer.** Auditing instructions, skills and tool descriptions written for older Claude models can expand a tool description that said too little. Time the audit's changes before counting them as a speedup.

**The gain is smaller than another team reported.** Expectations about a lever describe direction only. Seconds saved depend on the model, workload, traffic load, time of day and network, so a different figure may not indicate a fault.